Anyone looking for the accepted design of leadership succession and governance amendment in the Model Context Protocol (MCP) project will find it in a proposal that David Soria Parra wrote and sponsored, dated 2025-12-05 and filed as PR #2085. That proposal is SEP-2085, "Governance Succession and Amendment Procedures", a SEP of type Process. Because it has reached Final status, its text is preserved as history and is not updated when the protocol changes later. For requirements that are authoritative today, a reader should consult the current specification together with its changelog.